The Get Service Account endpoint of the Claude API, `GET /v1/organizations/service_accounts/{service_account_id}`, has a strict credential requirement: the caller must present an OAuth access token that carries the `org:admin` scope. Admin API keys are not accepted. The endpoint fetches one service account, which is a named non-human identity in the caller's organization, and the token is sent as a bearer value in the `Authorization` header.